Users of a gardening advice app noticed a change after the backend switched from Claude Opus 4.6 to Claude Opus 4.7. Asked how often to water tomatoes, the assistant now answers that question and stops, where it once volunteered extra tips. The developer had kept the same cost-saving setting.

That setting is effort (`output_config.effort`), which controls how many tokens Claude spends on a response. Claude Opus 4.7 respects effort levels more strictly than Claude Opus 4.6 does, especially at `low` and `medium`. At lower levels, Claude Opus 4.7 scopes its work to what was asked instead of doing more than requested.

A value carried over from Claude Opus 4.6 can therefore produce narrower answers on Claude Opus 4.7. The developer can name the extra topics in the request, since the model scopes its work to the request, or choose a higher level such as `high`, the API default.